**One call or all of them?**

Not every history rewrite has to touch each tool call. Should the fix for a Claude Messages API async tool error point to one specific call, the other calls stay as they are. Whatever gets rewritten ends up with a single final result in place of running and late results. For conversations on a message thread, change the copy your app holds and send it as a new create request. This repair is known as turning async calls into ordinary calls.